Search on Claude Enterprise can omit two groups of content after an organization sets up a customer-managed encryption key (CMEK):

* Content added on the day the key was added.
* Content added between key setup and December 10, 2026, which applies only if the key was added before that date.

In both groups, the content might be missing from search until it's next updated. An organization that adds its key on or after December 10, 2026 is subject to the first group only.